**Our inputs are a mess of Rust source, YAML configs, XML exports and a few Markdown notes. Which of these need converting before a Claude Managed Agents session can use them?**

None of them. In Claude Managed Agents (beta), an agent can work with any file type that you mount in its session sandbox, the environment where the agent reads and processes files. That covers source code (`.py`, `.js`, `.ts`, `.go`, `.rs`, and others), data files (`.csv`, `.json`, `.xml`, `.yaml`), documents (`.txt`, `.md`), archives and binary files.

Upload each one through the Files API and list it in the session's `resources` array, up to 500 files per session. On Amazon Bedrock, sessions get files without the Files API.